# Near-miss review: the company CA almost went into an MCP tunnel host

**Setting.** An engineer was deploying a Claude Enterprise MCP tunnel with Docker Compose. The deployment couldn't have a setup token, so the team chose "Your own CA". In that option the engineer supplies a certificate authority (CA), and the stack's setup component reads it from `data/own-ca`.

**What nearly happened.** The engineer planned to copy in the company CA's key. A reviewer objected, because anyone who can read `data/` on Docker Compose, or the namespace's Secrets on Kubernetes, can read the CA key.

**Correction.** The engineer created a CA for this tunnel only, in a new, empty directory:

```bash
(umask 077; openssl req -x509 -newkey ec -pkeyopt ec_paramgen_curve:secp384r1 \
  -pkeyopt ec_param_enc:named_curve -nodes -sha384 -days 1825 -keyout ca.key -out ca.crt \
  -config <(printf '%s\n' '[req]' prompt=no distinguished_name=dn x509_extensions=ca \
    '[dn]' 'CN=MCP Tunnel CA' '[ca]' basicConstraints=critical,CA:TRUE,pathlen:0 \
    keyUsage=critical,keyCertSign,cRLSign subjectKeyIdentifier=hash))
```

The engineer and an Owner (Owner or Primary Owner in claude.ai) then added the CA to the tunnel. In `docker-compose.yaml`, the `--register-ca` line became `--ca-dir=/data/own-ca`. From the deployment directory, the engineer ran:

```bash
sudo install -d -m 0700 -o 65532 -g 65532 data/own-ca &&
  sudo install -m 0400 -o 65532 -g 65532 /path/to/ca.crt /path/to/ca.key data/own-ca/ &&
  docker compose run --rm -T setup
```

**Verification.** The log's last line was `init completed successfully`. Had it ended differently, the next task would have been correcting the setup error.

**Follow-up.** The new `ca.key` moved from its creation directory to the secrets manager. The copy in `data/own-ca` stayed, because setup reads it.